A sales-reporting tool must analyze quarterly numbers in Excel and then turn them into a slide deck. The developer wonders whether to attach every available capability just in case.

Agent Skills, folders of instructions, scripts and resources for Claude, can be combined in one Claude API request when a task covers several document types or domains. Good pairings include Excel analysis with PowerPoint creation, a Word report with PDF export, and custom domain logic with document generation. Skills the task does not use should stay out, because they affect performance. This job needs two, shown with the Python SDK:

```python
client = anthropic.Anthropic()

response = client.messages.create(
    model="claude-opus-5-6",
    max_tokens=4096,
    container={
        "skills": [
            {"type": "anthropic", "skill_id": "xlsx", "version": "latest"},
            {"type": "anthropic", "skill_id": "pptx", "version": "latest"},
        ]
    },
    messages=[{"role": "user", "content": "Analyze Q3 sales and build a deck"}],
    tools=[{"type": "code_execution_20250825", "name": "code_execution"}],
)
```